Remote Control in Claude Code changed in version 2.1.339 to ask in the terminal before it turns on by default. Admins can still turn it on with `remoteControlAtStartup` in MDM or `managed-settings.json`. The release also changed how `disableRemoteControl` is read. To get Remote Control back where it is now off, remove this entry from your settings files:

```
disableRemoteControl: true
```